An attorney who describes a proposed worker arrangement in detail at the start should not be asked the same things again; only the missing pieces should prompt questions. That instruction to Claude comes from worker-classification, a skill in the employment-legal plugin of Anthropic's claude-for-legal repository. The same set of instructions has Claude read the team's jurisdictional footprint and escalation table from `~/.claude/plugins/config/claude-for-legal/employment-legal/CLAUDE.md` before running the full workflow.